**Caching "EFS approved" as a permanent flag**

*Asked by a Python developer:* For customers who applied to Anthropic for Enterprise Frontier Safeguards (EFS), I plan to write a boolean to our database once and trust it forever. Problem?

*Answer:* Yes, that flag can go stale. You may use EFS for such a customer only while `storage`, `cmek` and `human_review_exemption` all stay `active`, so keep retrieving the user profile on a schedule. With the Anthropic Python SDK:

```python
client = anthropic.Anthropic()

profile = client.user_profiles.retrieve(profile_id)
```

Check all three feature statuses each time and refresh your flag from the result. Two out of three isn't enough. When EFS has to end for the customer, you end it by moving their traffic.